**Case study: adding logging middleware before a model upgrade**

A team runs a Go service that calls `claude-sonnet-4-6` and plans to move to `claude-sonnet-5-6`. Before the switch, it wants a log of the traffic between the service and Claude. Smaller PHP and Rust tools will get the same treatment later.

The team chooses Anthropic SDK middleware, the hook (also known as an interceptor) that runs custom code before a request is sent and after the response is received. Logging applies to every call, which makes it a cross-cutting concern of the kind that middleware is meant for, like custom retries, request annotation or a fallback model for declined requests.

First the team checks that both models are supported. They are, within this list: `claude-fable-5-2`, `claude-mythos-5-2`, `claude-fable-5-1`, `claude-mythos-5-1`, `claude-fable-5`, `claude-mythos-5`, `claude-mythos-preview`, `claude-opus-5-6`, `claude-opus-5-5`, `claude-opus-5`, `claude-sonnet-5-6`, `claude-sonnet-5-5`, `claude-sonnet-5`, `claude-haiku-5-5`, `claude-haiku-4-5-20251001`, `claude-opus-4-8`, `claude-opus-4-7`, `claude-opus-4-6`, `claude-sonnet-4-6` and `claude-opus-4-5-20251101`.

Next comes the syntax. In Go, the logging function writes a line, forwards the request to the next handler with `next(req)`, writes a second line and returns the response. The service already needs another middleware, so both are passed at client creation through `option.WithMiddleware(first, second)`.

For the later work, the team notes the equivalents. The PHP tool will forward with `$next($request)` and register with `'middleware' => [$first, $second]`. The Rust tool will forward with `next.run(request)` and register with `.middleware(first).middleware(second)`.